**Why an Agent Skills request needs two arguments**

Skills run as code execution inside a container, so a Claude Messages API request has to answer two questions: which skills the container offers, and how Claude executes them. Both answers must be present on every request that uses Agent Skills. This Python call selects the `pdf` skill:

```python
client.messages.create(
    model="claude-opus-5-6", max_tokens=16000,
    container={"skills": [{"type": "anthropic", "skill_id": "pdf", "version": "latest"}]},
    tools=[{"type": "code_execution_20260521", "name": "code_execution"}],
    messages=messages,
)
```

Selection comes from the `skills` list in `container`, and execution comes from the `code_execution_20260521` entry in `tools`.